At a property management firm, Tomás is writing a Zoom chat bot that lets tenants' liaisons report a repair by filling in a few boxes. He has the idea clear but not the order of work: what the bot sends first, what comes back, and how the person learns the report went through.

For the Zoom Chatbot API, the Zoom plugin's team-chat skill, a partner-built plugin in the anthropics/knowledge-work-plugins repository, gives a three-step pattern. First, the bot sends a card with form fields. Second, the app receives the `chat_message.submit` webhook, which is how submissions arrive. Third, it validates the inputs and responds with either an updated card or a confirmation message. Tomás would check the repair report in that third step before replying that it was received.